"The limit was ten dollars, so why does this session cost more?" The question comes from the finance lead of a solar installer whose quoting agent runs roof analyses in the background while it chats with customers.

Those sessions use async tools in Claude Managed Agents (beta), where the agent makes tool calls from short scripts and keeps working while they run. In such a session, a session budget is not a hard ceiling. Work that is already open can continue at the cap, so the session's list cost can pass the budget.

A developer who needs to stay under a figure can leave room for that overrun when choosing the amount. The amount is in cents, so "1000" means $10. It has to be set in the request that creates the session, because a budget can't be added later.